A colleague's chat message to the developer of a pet-grooming scheduler lists four Anthropic identities "from memory" to let through Google Cloud's outsider-blocking policy. Four is too few.

Customer-owned storage in Enterprise Frontier Safeguards (EFS, beta) keeps Sealed Safety Data in your own bucket. If domain-restricted sharing is on, which limits IAM grants to your organization's members, seven Anthropic accounts need allowing. A policy requires `serviceAccount:` ahead of each address:

```
serviceAccount:anthropic-efs-ingest@anthropic-storage-us.iam.gserviceaccount.com
serviceAccount:anthropic-efs-read@anthropic-storage-us.iam.gserviceaccount.com
serviceAccount:anthropic-efs-maintenance@anthropic-storage-us.iam.gserviceaccount.com
serviceAccount:anthropic-efs-media-erasure@anthropic-storage-us.iam.gserviceaccount.com
serviceAccount:anthropic-efs-verify@anthropic-storage-us.iam.gserviceaccount.com
serviceAccount:anthropic-efs-transcripts@anthropic-storage-us.iam.gserviceaccount.com
serviceAccount:anthropic-efs-review@anthropic-storage-us.iam.gserviceaccount.com
```

All seven share the suffix `@anthropic-storage-us.iam.gserviceaccount.com`. Your project's own Cloud Storage service agent must be allowed as well. Without the accounts, applying the setup file from the Claude Console stops with an error.